# Troubleshooting: behavior that changed with Claude Desktop v18.19841.1

These symptoms trace back to changes in managed configuration keys that shipped in Claude Desktop v18.19841.1 (2026-12-01).

**Crash reports leave the network although the Sentry hosts are blocked.**
That release moved crash and error reports from Sentry to `claude.ai`, a breaking change listed under `disableEssentialTelemetry`. A block on the Sentry hosts does not stop the reports any more. Devices on earlier versions still send to the Sentry hosts.

**A plugin from a git marketplace is missing.**
For git repositories in `allowedPluginMarketplaces`, the app began to put a copy of each symbolic link's target where the link was. It also fetched each such marketplace again after the update, even one pinned to a commit. A plugin is left out if its folder or manifest is a submodule, or is a link that the app cannot copy. Replace the submodule or link with real files, then update the pin.

**Claude cannot edit a project folder in Code.**
Look at the folder's `mode` in `allowedWorkspaceFolders`. On a computer, or on a Linux or macOS SSH host, that has Claude Code managed settings, the app refuses changes by Claude's file tools to a folder marked `ro`. Change the `mode` to `rw` to allow edits.

**Cowork and Chat ignore personal instructions.**
When `allowedWorkspaceFolders` holds the home folder or any folder above it, Cowork and Chat do not load `~/.claude/CLAUDE.md` or `~/.claude/rules`.

**A listed folder on an SSH host stopped working.**
If the entry in `allowedWorkspaceFolders` is a symbolic link, check where the link leads and list the project folders at that location.